Some MCP servers have dynamic tools or prompts, so no static list can be written for them. An MCPB v0.4 manifest (the file describing a local server bundled with its runtime) signals this with a flag:

```json
"tools_generated": true
```

The matching flag for prompts is `prompts_generated`. A server whose tools or prompts can be listed statically may declare them so that the marketplace displays them. Such a list is optional, serves display only and has no runtime enforcement. The fields for it are `tools` and `prompts`.